`agent.thread_message_sent` is the event type under which advice appears when a client lists the advisor thread's own events in Claude Managed Agents (beta). The advisor is the model that the primary thread consults, and each consultation runs in a thread named `anthropic.advisor`. On the session's event stream this event type is absent for consultations; there the advice arrives as `agent.thread_message_received`. The advisor's thinking is never surfaced. Amazon Bedrock does not offer advisor models.